Hannah maintains a small Model Context Protocol (MCP) server that asks users for their GitHub username through a form in the client. After hearing that the way servers ask users for input was redesigned, she has set aside a day to rewrite it.

Very little has to change. Her server uses form mode elicitation, the in-band way to request structured data, and MCP proposal SEP-1036 (2025-07-22) made only one change to such requests: a new `mode` field in the params of `elicitation/create`. The `message` and `requestedSchema` stay as they were:

```json
{
  "jsonrpc": "2.0",
  "id": 1,
  "method": "elicitation/create",
  "params": {
    "mode": "form",
    "message": "Please provide your GitHub username",
    "requestedSchema": {
      "type": "object",
      "properties": {
        "name": {
          "type": "string"
        }
      },
      "required": ["name"]
    }
  }
}
```

Protocol changes made after SEP-1036 became Final are not reflected in it, so Hannah also checks the current MCP specification and its changelog.